**Troubleshooting: HTTP 409 or null content when updating a memory (Claude API, beta)**

These entries cover `POST /v1/memory_stores/{memory_store_id}/memories/{memory_id}`, the endpoint that updates a memory (a text document at a path in a memory store).

**Symptom: a request with a `precondition` returns HTTP 409.**

The `precondition` body parameter states a condition that the memory must meet before the update applies, and a failed condition produces status 409. Its shape is:

```json
{
  "precondition": {
    "type": "content_sha256",
    "content_sha256": "<64 lowercase hexadecimal characters>"
  }
}
```

The hash is the expected `content_sha256` of the stored memory, meaning the text currently saved and not the new text being sent. Check these points:

- Whether the hash is stale. It normally comes from an earlier read or list call, so fetch the current value and decide whether the update should still go ahead.
- Whether a locally computed hash used the right input. The server applies no content normalization, so the correct value is the SHA-256 of the exact UTF-8 content bytes. An extra trailing newline in your copy yields a different hash.

Separately, the value must match `^[a-f0-9]{64}$`, which excludes uppercase hex digits. If no guard is wanted, omit `precondition` and the update applies unconditionally.

**Symptom: the update returns 200, but `content` is `null`.**

A null here reflects the view. Update operations default to `view=basic`, and the basic view returns `content` as `null`. The fields `content_size_bytes` and `content_sha256` are always set, so they can show what is stored without fetching the text. Add the query parameter `view=full` to get the content in the response.